`type`, inside the Compliance API's `purview_sensitivity_labels` object (beta, Claude Enterprise), tells parsing code whether Anthropic read a file's Microsoft Purview sensitivity labels. Its values are `found`, `unreadable`, `not_applicable`, and `not_checked`, and any other value should be handled as `not_checked`. With `found`, the labels are in `labels`, a list of at most 16 that can be empty or incomplete.

```json
{
  "purview_sensitivity_labels": {
    "type": "found",
    "labels": [
      {
        "label_id": "1e5447a7-0548-4856-b1af-4c253c3ad016",
        "entra_tenant_id": "f44a5b26-9898-45b5-9cf1-e62a1a758d3c",
        "set_at": "2026-09-30T14:02:11Z",
        "has_protection": false
      }
    ]
  }
}
```